**Where a local MCP server gets its credentials**

A server that runs locally should read credentials from the environment, and it can also draw them from libraries embedded in its own code. This is the guidance for servers on the stdio transport in the Model Context Protocol (MCP, version 2026-07-28). The browser-based OAuth 2.1 flow, with its access tokens and authorization server, is intended for MCP servers reached over HTTP-based transports rather than for stdio servers.